"HTTP Exchange Logs" is the tab in the Streamlit UI of Anthropic's claude-quickstarts computer-use-demo that lists the API requests of the current session. Every Playwright run opens a fresh Streamlit session, so the tab contains only the requests of that run, and the demo's `verify` skill says to capture it in the same run. The skill's `drive.py` script opens the tab before closing the browser:

```python
page.get_by_role("tab", name="HTTP Exchange Logs").click()
```